Instead of hard-coding each Claude model's token limits and supported features, a program could read them from the platform as of March 18, 2026. Responses carried `max_input_tokens` and `max_tokens` along with a `capabilities` object, whether the program listed models with `GET /v1/models` or fetched a single one with `GET /v1/models/{model_id}`. Both endpoints belong to the Models API, and Anthropic described the additions as model capability fields.